An API key committed to a public repository by mistake is a typical way for credentials to reach an attacker. Exploiting such a key becomes much harder when the Claude organization admits covered requests from trusted IP ranges only. That restriction can keep data from leaking, and it makes charges for someone else's abuse less likely. Anthropic calls this control IP allowlisting. Because it is a beta offering, provided under the customer's agreement with Anthropic (the Commercial Terms of Service and the Service Specific Terms, for example), both its settings and its behavior can still change.